The Vasara plugin for Claude has three tools that search chunks, meaning portions of text, within a court case or a document. They are `search-chunks-from-court-case-by-number`, `search-chunks-from-document-by-id` and `search-chunks-from-document-by-title`. Vasara covers Lithuanian and EU legal sources, and its marketplace listing says users can pull specific passages from long documents.